**Q: New to this. If a sandboxed program requests a huge file and then stops reading, how much of it piles up inside srt?**

With `tlsTerminate` enabled in Anthropic Sandbox Runtime (srt), two thresholds bound it. The response waits once about 1 MiB is queued for that one client. It also waits once all tunnels together have 256 MiB queued. A tunnel here is a connection that a client opened through the proxy with CONNECT. Both thresholds for responses hold on Node and Bun alike. Uploads are a different case: under Bun, a request body sent to an upstream that has stopped reading is buffered in the SRT process without bound.